Priyanka, a site reliability engineer, expects Claude to work through a backlog of AWS cleanup requests in a Slack channel all afternoon. To prepare, she opened the IAM role's settings in AWS and raised its maximum session duration well above an hour. The sessions that Claude opens still last 60 minutes, and she wonders whether she changed the wrong role.

She changed a setting that makes no difference here. In Claude Tag's federated agent access, which lets Claude use an AWS role in Slack channels under the organization's agent identity, a role session lasts 1 hour. The exchange in which Claude obtains the role session doesn't ask for a longer one, so raising the role's maximum session duration has no effect. Priyanka has no reason to keep the higher value for Claude's sake.